On Claude Models on Google Cloud (Anthropic managed), the Rate Limits API is reachable for the endpoints that read limits. Two things change in the request compared with a direct call to the Claude Admin API. The platform's base URL replaces `https://api.anthropic.com`, and the platform's credentials replace the Admin API key.